A moving company's quoting agent, built on Claude, can call a distance calculator, and the latest prompt edit urges it to do so. Quote accuracy went up. The developer assumes the calculator deserves the credit, though nothing she records shows how often it was called.

The `/claude-api hillclimb` workflow keeps two questions apart: whether the mechanism engaged, and whether it helped. She adds an engagement column, distinct from the score, holding a leading indicator that the mechanism fired. Here that is how often the agent called the tool; for other agents it might be memory writes or whether an artifact was produced.

Reading both columns together tells her what to trust. A score that moved while the call rate stayed flat probably reflects noise or an artifact of the eval harness. She works out which of the two it is before adding another change.